A loop reading a Claude Managed Agents session stream has two reasons to end. One is that the session has gone idle and is not waiting on the client, so its stop reason differs from `requires_action`. The other is that the session has been terminated, which arrives as a `session.status_terminated` event. This PHP SDK loop over the beta stream covers both:

```php
foreach ($stream as $event) {
    if ($event->type === 'session.status_idle' && $event->stopReason->type !== 'requires_action') {
        break;
    }
    if ($event->type === 'session.status_terminated') {
        break;
    }
}
$stream->close();
```